**Decision guide: which zero data retention offering covers your Claude Code use?**

Claude Code can be covered by zero data retention (ZDR), meaning that prompts and responses are not stored at rest after a response is returned, except where law or misuse prevention requires it. Two separate offerings provide this coverage, and the way you access Claude Code determines which one matters.

**You run Claude Code with pay-as-you-go API keys from a Commercial organization.** Coverage comes from the legacy zero data retention arrangement (Legacy ZDR) for the Claude API. If the organization that issued the keys holds that arrangement, its Claude Code usage is covered. If it has no such arrangement, ZDR for the Claude API is requested from the Anthropic sales team at claude.com/contact-sales.

**You use Claude Code through Claude Enterprise.** A different offering applies, named ZDR for Claude Code on Claude Enterprise. It takes effect only when Anthropic has enabled it for your organization.

**You need details on disabled features or on requesting enablement.** Claude Enterprise organizations can find both at code.claude.com/docs/en/zero-data-retention. That guide is written for Claude Enterprise only. It does not describe the Legacy ZDR arrangement for the Claude API, so a team working with API keys should not read its contents as a description of its own arrangement.

In short, API keys point to Legacy ZDR held by a Commercial organization, and Claude Enterprise access points to the Enterprise-specific offering. Check for the offering that matches your access path.